`next_page` is the opaque token that paginates the project list and the project attachment list in Anthropic's Compliance API for Claude Enterprise. Send it back as the `page` query parameter. Chats and the Activity Feed use `first_id`/`last_id` cursors instead. A page can hold fewer entries than `limit`, or none, while `has_more` is `true`, so continue until `has_more` is `false`. In this cURL request, `$NEXT_PAGE` holds the previous response's token:

```bash
curl --fail-with-body -sS -G \
  "https://api.anthropic.com/v1/compliance/apps/projects/claude_proj_01KGp4eZNug9ri4kE35RSppq/attachments" \
  -H "x-api-key: $ANTHROPIC_COMPLIANCE_ACCESS_KEY" \
  -H "anthropic-version: 2026-10-21" \
  --data-urlencode "page=$NEXT_PAGE"
```